A bike-share company sorts rider feedback messages with Claude Haiku. The developer inheriting the classifier wants to know which Haiku versions are safe to build on and how long each is expected to last.

Two Haiku models are Active in Anthropic's lifecycle, which means fully supported and recommended for use. `claude-haiku-5-5` has a tentative retirement date of not sooner than October 7, 2027. `claude-haiku-4-5-20251001` has a tentative retirement date of not sooner than October 15, 2026.

The gap is nearly a year, so `claude-haiku-5-5` gives the classifier the later date. The October 15, 2026 figure is an earliest tentative point: `claude-haiku-4-5-20251001` is listed as Active with no deprecation date. Both dates apply to Anthropic-operated platforms such as the Claude API, whereas partner-operated Amazon Bedrock and Claude Models on Google Cloud (Google managed) can differ.